A site reliability engineer suspects that one of the tool servers attached to his coding session is down. He types `/mcp` in a browser on a borrowed computer and gets a directory of connectors, which isn't the health check he expected.

He is working through Remote Control, which drives a Claude Code session on his own machine from claude.ai/code or the Claude mobile app. His local MCP servers stay available that way, but `/mcp` behaves differently on each surface. From the mobile app, it returns a text summary of server status instead of opening the picker. On the web, `/mcp` on its own opens a directory of claude.ai connectors instead of returning the summary.

For a status check away from his terminal, he should open the session in the Claude mobile app and send:

```text
/mcp
```